**Retiring an MCP server and making sure its route is gone**

Consider a Claude Platform MCP tunnel (research preview) with `docs` and `search` entries under `gateway.config.routes`, where `search` is being retired. An upgrade of the Anthropic chart can leave `search` in place with no error, because Helm deep-merges values and may not drop the deleted key. The flag associated with this risk is `--reuse-values`. Keeping a complete values file that lists only the remaining routes, and upgrading from it, avoids depending on that flag.

```yaml
gateway:
  config:
    routes:
      docs: http://docs-mcp.internal:8080
```